An IT administrator, Beatriz, ties certain machines to particular developers for their Claude Code work. She is sketching a lookup table to translate between the user identifier that her internal service sees and the ones that her provisioning scripts handle.

No table is needed. In a Claude Code self-hosted environment (public beta on Team and Enterprise plans), the session token's `ccr:account_id` claim is the creating user's Anthropic account ID, a tagged `user_...` ID. It equals `act.sub` with the `user:` prefix removed.

The spawn-runner hook's `CLAUDE_RUNNER_ACCOUNT_ID` carries that same value, and the `--lock-to-account` flag accepts it, so all three compare as equal strings. Beatriz can compare them directly.

One exception matters for her service: sessions created by the organization's service identity have an `agent:` subject in `act.sub` and omit `ccr:account_id` entirely.